**What has to be in place before a `tool_reference` addition will work?**

*I'd like Claude to get a forecast tool only after the user starts planning a trip.*

With mid-conversation tool changes (a Claude API beta), a tool added by reference must already be declared in `tools[]`, and it needs `"defer_loading": True` if it starts hidden. In Python, declare it first, then append the addition when the time comes:

```python
tools = [
    {"name": "get_forecast", "description": "Get 5-day forecast",
     "input_schema": {"type": "object", "properties": {"city": {"type": "string"}}},
     "defer_loading": True},
]

messages.append({"role": "system", "content": [
    {"type": "tool_addition", "tool": {"type": "tool_reference", "name": "get_forecast"}},
]})
```

You also need the beta header `inline-tools-2026-09-15` or `mid-conversation-tool-changes-2026-07-01` (Bedrock Mantle and Vertex have only the latter) and a supported model, for example Claude Haiku 5.5 but not Claude Sonnet 5.